Diego built his recipe-archive connector by following the Claude connector quickstart, and it works well for searching and saving text. Now he wants users to send photos of handwritten recipe cards and get a cookbook file back. He plans to add both tools without touching his dependencies, where `@modelcontextprotocol/sdk` sits at version 1.32.2.

What he wants is file transfers for Claude connectors, which use the experimental `io.modelcontextprotocol/files` extension, but his installed version can't deliver them. Version 1.32.2 of `@modelcontextprotocol/sdk`, the package that the quickstart uses, supports neither uploads nor downloads.

He has to move to a library version that supports MCP revision 2026-07-28. For the photo uploads, that version must also let a tool return an `input_required` result with his own `_meta`.